**Searching DataCamp content without signing in**

No sign-in is required to search by keyword, to fetch a specific course or exercise by ID, or to get a summary on demand when an AI assistant is working with DataCamp's catalog. That access is direct and spans the whole catalog: courses, tutorials, projects, and exercises. It comes from the DataCamp plugin in the Claude marketplace, whose listing makes these claims.